Whose identity ends up in the token when spiffe-helper fetches it for a Claude API workload? In the file-based Workload Identity Federation setup, Idira Secure Workload Access (SWA) identifies spiffe-helper, so the SPIFFE ID reflects where the helper runs. In a Kubernetes pod, take the pod's namespace and Kubernetes service account and place them in `spiffe://<trust-domain>/<node-group>/ns/<namespace>/sa/<service-account>`. On a Unix host, the pattern is `spiffe://<trust-domain>/<node-group>/workload/<identifier>`. These two patterns are the default SWA node group templates.